Speed from one model and stronger judgment from another can be combined within a single generation on Claude Platform. The faster model acts as executor and does the generating. When it wants a plan, or when its approach needs correcting, it consults a more capable model that serves as advisor. The feature that sets up this pairing of executor and advisor is the advisor tool.